**Q: What percentage of the input price is a prompt cache read on Claude?**

That depends on the model, and there are three rates. Claude Fable 5.2, Claude Mythos 5.2, Claude Fable 5.1 and Claude Mythos 5.1 bill cache reads at 2.5% of the base input price. Claude Opus 5.6, Claude Opus 5.5, Claude Sonnet 5.6 and Claude Sonnet 5.5 bill them at 5%. The standard rate outside those groups is 10%. Apply the percentage to each model's own input price: 2.5% of the $8 per million tokens on Claude Mythos 5.2 is $0.20, and 5% of the $2 on Claude Sonnet 5.6 is $0.10.